**`low` effort works great for our Claude Haiku 5.5 FAQ chat. Any reason not to reuse it for a multi-step agent with a very long prompt?**

There is one. `low` is the cheapest and fastest effort level on Claude Haiku 5.5, and your FAQ chat is the kind of job it suits, along with short tool tasks and simple, high-volume requests.

Long agent prompts expose its weakness. At `low`, Claude Haiku 5.5 is more likely to skip a search, stop early or skip a check.

Effort is the main control for how much the model thinks, and you set it per request with `output_config.effort` in the Messages API. Keep `low` for the chat and give the agent its own value. `medium` is the default and the start for most work, and `high` is the level for longer agent tasks.